**Troubleshooting a connector that Claude Code doesn't list**

Efua Kamara added a calendar-booking tool as a connector (an MCP server on her claude.ai account) this morning. It works on the web, yet `/mcp` in Claude Code has no trace of it.

Connectors load only when a claude.ai subscription login is the active authentication method, so the first thing to check is what Claude Code is signed in with.

1. Run `/status` to see the active method.
2. Remove whatever overrides the subscription login: unset the environment variable, delete the `apiKeyHelper` setting, or switch off the Anthropic profile.
3. Run `/login` and select the claude.ai account.

In Efua's case an old variable was the culprit, so she clears it in her shell:

```bash
unset ANTHROPIC_AUTH_TOKEN
```

She then starts Claude Code, runs `/login`, and checks `/mcp` again.